**Making background runs use one known agent version**

When all the work in a background workflow run should go to the same revision of the same saved agent, Claude Managed Agents (beta) needs two things: no agents defined by the workflow itself, and a list containing just that agent with its version. Both go in the `workflows` setting of a `multiagent` block whose type is `multiagent_20261001`, which Amazon Bedrock doesn't support:

```json
"workflows": {
  "type": "enabled",
  "inline_agents": { "type": "disabled" },
  "predefined_agents": [
    { "type": "agent", "id": "agent_01Lm4cV8yQ2tNs7XbKdR5h", "version": 2 }
  ]
}
```